A buyer at a small machine shop has just heard that a vendor's bar stock caused a run of cracked parts. He uses the Claude for Manufacturing plugin but has never memorized a skill name, and he wonders what to type.

Plain words are enough, because the plugin is built so that a person describes the need and the right skill picks it up. The `supplier-escape-to-alternate-source` skill is meant for requests such as "run the supplier escape chain," "a supplier caused this, find us an alternate," or "supplier escape to alternate source." It also covers any request to source around a supplier who caused a defect. Such a request starts the chain of `ncr-writeup`, `root-cause-capa` and `supplier-quote-request`, which runs from the nonconformance to a request for quotation aimed at an alternate source. A human owner still has to stand behind the supplier-caused determination before it acts.